**Postmortem: a Claude API speed-up that disappeared on a second look**

**What happened (hypothetical).** A team changed how its invoice-extraction service calls the Claude API. They timed the new version on Tuesday evening from a laptop and compared it with a figure recorded on Monday morning from a production host. The new version looked faster, and a later test couldn't reproduce the gain.

**What went wrong in the test.** Latency varies with traffic load and time of day, so two sessions can't be compared. A fair test puts the current setup and the changed setup in one run, interleaved, over the same tasks. The prompt cache is warm, and the client sees what production sees.

**What went wrong in the reading.** Nobody had measured the noise. On the project's eval (its quality test suite), the unchanged setup is run twice, and the gap between those two runs is the noise floor. In the repeat test the difference between old and new fell inside that gap. The correct finding was "can't tell", which leaves open that the change has a real effect. Had the budget been too small for those repeats on the whole eval, a slice would have served, with the outcome reported as a direction instead of a number.

**What went wrong in the report.** It had no assumptions section, so the mismatch stayed hidden. That section records:

- the scope
- which wait is measured, and at which percentile
- the quality bar and the cost limit
- the platform
- where and when the baseline was measured
- which documentation pages were opened, and when

An entry reading "baseline: production host, Monday morning" would have exposed the problem to any reviewer.